Network reachability is all it takes to get from a process to your MCP servers through the proxy of a Claude Enterprise MCP tunnel. The proxy doesn't verify its caller, so callers inside your network get through too, and the tunnel presents no authentication of its own to the servers. Sign-in therefore belongs on every server. The mechanism to require is OAuth, in the form the MCP authorization specification describes, and you should find out whether your setup also needs OAuth sign-in configured through the tunnel.